**Order and type of thread events returned on Amazon Bedrock**

Thread events from Claude Managed Agents on Amazon Bedrock come back already sorted, and the sort key is the `processed_at` field. Every item returned by the beta List Session Thread Events endpoint is a `BetaManagedAgentsBedrockSessionEvent` object belonging to the requested thread. A client finds these objects in an array in the response body, under the field named `data`.